**Calling Claude on Vertex AI from C#**

A C# developer who wants to reach Claude through Vertex AI uses a dedicated package of the Anthropic C# SDK, named Anthropic.Vertex. Support for Vertex as a provider arrived on 2026-02-12, when version 0.0.1 of that package was released with the Vertex provider as its one feature. Version 1.0.0 followed on 2026-10-21.